The stop request has gone out for a public library's catalog-cleanup agent, and the developer wants to watch it finish and see which sessions the agent had. She works with the Python SDK against a self-hosted Claude Managed Agents server.

Retrieving the agent shows the state of the pause, and listing by `agent_id` shows its sessions, archived ones included:

```python
client = Anthropic()

agent = client.beta.agents.retrieve("agent_local_011CYm1BLqPXpQRk5khsSXrs")
print(agent.to_dict().get("status"))

for session in client.beta.sessions.list(agent_id=agent.id, include_archived=True):
    print(session.id, session.environment_id, session.status)
```

She reruns the script until the printed `status.type` is `paused`, which usually happens within 30 seconds. The session list depends on her role, because only an administrator sees all of the agent's sessions. `paused` also covers only what the server has recorded about the agent's own sessions, so she still checks which containers or pods are running.